**Where does `FileID` go in `BetaSessionResourceAddParams`? I'm new to the Go SDK and the struct confuses me.**

It sits one level down. `anthropic.BetaSessionResourceAddParams` has a field called `BetaManagedAgentsFileResourceParams`, of the type with the same name, and `FileID` belongs inside that. To attach an uploaded file to an open Claude Managed Agents session, pass the session ID and this nested value to `client.Beta.Sessions.Resources.Add`:

```go
resource, err := client.Beta.Sessions.Resources.Add(ctx, session.ID, anthropic.BetaSessionResourceAddParams{
    BetaManagedAgentsFileResourceParams: anthropic.BetaManagedAgentsFileResourceParams{
        FileID: file.ID,
    },
})
if err != nil {
    panic(err)
}
fmt.Println(resource.ID) // "sesrsc_01ABC..."
```

`file.ID` comes from an earlier `client.Beta.Files.Upload` call in the Anthropic Go SDK. The resource that comes back has an ID of its own, such as `sesrsc_01ABC...`.